Tomás, an indie game developer, had a specific technical question he hoped to raise in person. He also wanted to see products in action without missing talks. He needed to know what he could do spontaneously and what required planning.

At Code with Claude: Extended San Francisco, Anthropic's May 7, 2026 event, both demos and office hours were scheduled to run all day. The two worked differently. Attendees could drop by a demo between sessions. Office hours required signing up in advance. For Tomás, that meant reserving an office hours spot ahead of time for his question, and leaving the demos for gaps between the talks he wanted to hear.